**Permission mode** determines when Claude asks you before it acts in unified Claude, the experience where chat and Claude Cowork share one conversation. It has two modes, **Manual** and **Auto**. On web or desktop, click **Manual** or **Auto** at the bottom of the message box to change it. In the iOS and Android apps, tap **+** and then **Permission**, an item that may sit under **More**.